# Worked example: reading a tunnel's certificates with curl

An engineer maintains an existing integration with Anthropic's Admin API and wants to see the certificates registered on one MCP tunnel. The beta endpoint for this is List Tunnel Certificates. It is deprecated in favor of `/v1/tunnels` on the Claude API and works only until the migration window ends.

**Step 1: identify the tunnel.** The only path parameter is `tunnel_id`, a string holding the tunnel's ID, such as `tnl_01Hx9Kp2RtQvMn3sWbYdLcF8`. The engineer stores it in `TUNNEL_ID`.

**Step 2: send the request.**

```bash
curl https://api.anthropic.com/v1/organizations/tunnels/$TUNNEL_ID/certificates \
    -H 'anthropic-version: 2026-10-21' \
    -H 'anthropic-beta: mcp-tunnels-2026-05-19' \
    -H "Authorization: Bearer $ANTHROPIC_API_KEY"
```

The `anthropic-version` line could be dropped, because that header is optional here. With no query parameters, archived certificates are left out. Setting the boolean `include_archived`, which defaults to `false`, brings them into the results.

**Step 3: read the body.** A 200 response has this shape:

```json
{
  "data": [
    {
      "id": "tcrt_01JmWq4ZxnBvR7tKpY2sLdH9",
      "archived_at": "2024-11-01T23:59:27.427722Z",
      "created_at": "2024-10-30T23:58:27.427722Z",
      "expires_at": "2024-10-30T23:58:27.427722Z",
      "fingerprint": "9f86d081884c7d659a2feaa0c55ad015a3bf4f1b2b0b822cd15d6c15b0f00a08",
      "tunnel_id": "tnl_01Hx9Kp2RtQvMn3sWbYdLcF8",
      "type": "tunnel_certificate"
    }
  ],
  "next_page": "page_MjAyNS0wNS0xNFQwMDowMDowMFo="
}
```

The `data` array holds `BetaOrganizationTunnelCertificate` objects. The one shown has an `id` beginning with `tcrt_`, three timestamps (`archived_at`, `created_at` and `expires_at`), a `fingerprint`, a `tunnel_id` and the `type` value `"tunnel_certificate"`. Beside the array, `next_page` is either an opaque cursor string for the next page or `null` when no more results remain.